Every time she switches between her desktop and her laptop, the author of a knitting-pattern translator edits a string at the top of `Program.cs` to paste in her Claude secret. She would like the code to be identical on both machines.

The Anthropic C# SDK handles this when the client is constructed with no settings:

```csharp
using Anthropic;

AnthropicClient client = new();
```

Built this way, `AnthropicClient` looks to the environment for its credentials. It can use the `ANTHROPIC_API_KEY` variable, the `ANTHROPIC_AUTH_TOKEN` variable, or a profile created by running `ant auth login`. She sets up one of these on each computer and deletes the pasted string. This default form is the preferred one for local development, and a key should not be hardcoded in the program.